Anders wants an overview table of everything his agent is tracking for a warehouse software rollout. He added a column for each item's long explanation, and it comes up empty on every row.

The table is fed by `TaskList`, a tool in the TypeScript Agent SDK that returns a snapshot of all tasks in the current list. Its `tasks` array items have `id`, `subject`, `status`, `blockedBy` and an optional `owner`. They carry no `description` or `blocks` field. Those two belong to the output of `TaskGet`, which returns the full record for one task.

```typescript
function waiting(out: TaskListOutput) {
  return out.tasks.filter((t) => t.blockedBy.length > 0);
}
```

Both tools are available by default only on Claude Opus 4.7, Claude Sonnet 4.6, Claude Haiku 4.5 and earlier models in Claude Code v2.1.268 and later (SDK v0.3.268 onward); other models require opting in.